**Odd coincidence? We fixed the thinking drops in our Sonnet 5.5 agent and our prompt cache hit numbers went up too.**

That's the usual result. Sonnet 5.5 has preserved thinking, the Claude API check that invalidates a replayed `thinking` block when the `system` prompt, the set of `tools` or an earlier message has changed. Most edits that trip this check also restart the prompt cache, so removing one tends to show up in both measurements.

The overlap runs the other way as well. A mid-task edit to earlier content found while auditing the cache is the same finding as a thinking break. The two disciplines are very nearly the same, and a harness that is already append-only for caching pays nothing extra for preserved thinking.